**I'm new to Claude and would like to feed Claude Fable 5 long reports with screenshots. How much can it read and write, and how recent is its knowledge?**

Screenshots work, since Claude Fable 5 accepts both text and images as input. What comes back is text only. Its context window, the amount of material it can work with in one request, is 1M tokens. Its maximum output is 128K tokens, a limit that applies to the synchronous Messages API.

Two dates describe its knowledge, and they match: the training data cutoff is January 2026, and so is the reliable knowledge cutoff, meaning the date through which the model's knowledge is most extensive and dependable. If your reports concern later events, include those details in the prompt.